Arjun, founder of a small bakery chain, installs a plugin to gather his brand documents and runs it right away, without having linked any of his company's tools. He wants to know what he can connect.

The `/brand-voice:discover-brand` command in Tribe AI's Brand Voice plugin for Claude Cowork has an instruction for this case, since it can only search platforms that are connected. If there are none, it tells Claude to inform the user which MCP servers the plugin supports: Notion, Atlassian Confluence, Box, Figma, Gong, Granola and Microsoft 365. Claude is also to mention that Google Drive and Slack are available as native Claude integrations. So if Arjun's files are in Box, the route is a supported MCP server, and if they are in Google Drive, it is the native integration.